Variance commentary in Claude Cowork can be drafted from an ordinary prompt with no plugin installed, which matters when an admin controls plugins and the relevant one is not yet available. Teams that can add a plugin get a head start from a package of eight close-week skills, `/variance-analysis` among them, meant to speed up journal entries, reconciliation, financial statements and variance analysis. That package is Cowork's Finance plugin.